**Runbook: recurring upkeep for a Claude API eval**

This runbook lists maintenance work for an eval, the set of graded test cases that a team uses to compare models, prompts or configurations. It rests on two practices: running the eval as a living suite, and having a strong model review it periodically. Both are worth adopting after any audit, whether the audit found serious defects or none.

**Trigger: production shows a failure mode that the eval does not cover.**
Action: turn that failure mode into an eval case.

**Trigger: an item has become saturated**, meaning that it no longer separates the systems being compared.
Action: harden the item.

**Trigger: the judge has drifted.** The judge is the model that grades outputs, and its grading can shift over time.
Action: re-calibrate it.

Those three actions are what a living suite consists of. The fourth entry does not wait for an event.

**Trigger: periodic.**
Action:
1. Give a strong model the cases, the rubric (the grading criteria) and a few transcripts that have already been graded.
2. Ask it where a reasonable person would disagree with the label.

**How this relates to a full audit.** The eval health checklist inspects large case sets in three tiers. Tier 1 is a script that checks every case for such things as duplicates, label balance and malformed rows. Tier 2 is a close read of twenty to fifty sampled cases. The tier-3 auditor is the scaled-up version of the strong-model review above, so the periodic review is the same idea at a small size.